Mei, a data engineer, lets Claude Code sessions on self-hosted runners run BigQuery queries with a Google Cloud service account key. She limited the credential to the path prefix `/bigquery/v2/projects/<project>/` and expected the sessions to touch only that project's data.

For sessions behind the self-hosted Agent Proxy (public beta), that prefix checks just the project named in the URL. The tables and buckets that a job reads and writes are named in the request body, and path limits don't check the body.

The reach of a session's job therefore follows the service account. It can read any table or bucket that the account can read. It can write to any dataset or bucket that grants the account write access, even one in another organization.